Keeping new Lucid documents aligned with company standards, user preferences, best practices and stable formatting is the purpose of one skill in Claude's Lucid plugin. The means is template documents, and the skill covers both the method of using them and the occasions that call for them. This guide to creating new documents appears in the plugin's Claude marketplace listing under the name `find-and-use-lucid-templates`.